**Not every caller in a session has its own MCP token**

Some calls in a Claude Managed Agents session reach the MCP server with the access token of the session's agent even though something else made them. That happens in two cases: when the caller is an inline agent, and when it is an outcome evaluation. The rule belongs to workload authorization grants (`wag` credentials, beta), where Anthropic obtains tokens for agents and no distinct token is issued for either of these.